After a long drafting session, a postdoctoral researcher opens the newest file in her project folder and finds only the back part of her protocol. She worries that the earlier chapters were lost.

The clinical-trial-protocol skill, from Anthropic's anthropics/healthcare GitHub repository, saves its work in separate waypoint files. Step 4 tells Claude to create `waypoints/04_protocol_operations.md` with Sections 8-11 only. The procedure is to generate Section 8, then Section 9 using the sample size calculation results, then Sections 10 and 11, write them all to the new file, and confirm that the file was created.

The earlier material sits in `waypoints/02_protocol_foundation.md` (Sections 1-5) and `waypoints/03_protocol_intervention.md` (Sections 6-7). The skill notes that the final concatenation of all sections is performed in Step 5.